An onboarding coordinator keeps a running list of employees who need Claude. She wants staff to sign in with their existing agency login, and she would like the agency's directory connected too.

Claude for Government covers both on the Identity and access page. A tenant administrator, one of the people who manage the agency's overall deployment, connects the agency's single sign-on there. The same administrator can also connect directory provisioning (SCIM), which is optional. The coordinator should take both requests to a tenant administrator. All organizations share the single sign-on connection, so it is set up once. One more piece governs access: routing rules decide which organization each person joins, and a new person who matches no rule cannot sign in until a rule that covers them is added.